**First sign-in to a server your organization added**

Lena, a new account manager, hears that IT added a CRM connection to Claude Desktop, but no login window ever appears. That is normal for a managed MCP server with OAuth: no browser opens until the user clicks. She goes to **Plugins**, finds the server under **From your organization**, clicks **Add**, and has 30 minutes to finish signing in through the browser. Once a token is stored, the server connects whenever the app launches.

On Claude Desktop versions before 20.3155.0, the steps differ: she clicks **Connect** under **Plugins > Your plugins > Show all**, and the limit is 120 seconds.

Administrators face a tighter clock when testing. A sign-in started from a test in the in-app configuration window must finish within 120 seconds in every version. They can also configure a server to connect users without a click.